**Q: I asked `/law-student:flashcards` for 20 cards from my notes and got 8. Bug?**

That is intended behavior if your notes supported only 8 confident cards. The flashcards skill in the law-student plugin of Anthropic's claude-for-legal repository tells Claude not to invent cards to hit a count target. It uses this very number as its example: if only 8 confident cards can be generated from the material you supplied, you get 8.

The reasoning involves the `[VERIFY]` tag, which the skill has Claude put on cards generated from its own knowledge without a source, so that you check them before memorizing. According to the skill, padding a deck with `[VERIFY]`-heavy guesses is worse than delivering a smaller deck.